Diego's contract-comparison agent had old tool output removed midway through a run, and he wants a list of which documents it could still see afterward.

The Claude Cookbook context engineering notebook includes a Python helper for this question about tool-result clearing, the Claude API feature that replaces results older than the last `keep` tool uses with placeholders:

```python
def show_cleared_reads(result: SessionResult, keep: int):
```

`result` is the session record returned by the notebook's agent loop, `run_research_session`. The helper reconstructs the order of tool uses and marks any file read outside the surviving `keep` window as cleared. If clearing never fired, it reports that all file reads remain in context.

One limit applies: `show_cleared_reads` considers only the boundary of the last clearing event. When clearing fires multiple times, files that were cleared earlier and then re-read may be misclassified, so Diego should check how many clearing events his run logged.